Priya's warehouse assistant, written in C#, lets Claude look up stock levels through functions that she defined. She maintains her own loop for it: send a request, see which function Claude wants, run it, send the result back, repeat. The loop keeps collecting edge cases, and she would like the library to carry that work.

The tool runner in the Anthropic C# SDK is the feature to look at. It was added in version 12.16.0, released on 2026-04-16, and it arrived as a beta. The same release added the model `claude-opus-4-7`, token budgets and `user_profiles`. Priya upgrades to 12.16.0 or later to try the tool runner in place of her loop, and she records its beta label in her notes. That single upgrade also gives her SDK support for `claude-opus-4-7`.